A law-school moot court simulator has Claude play opposing counsel for an hour of back-and-forth argument. The developer's request builder pastes the full transcript into every call and wonders whether the server could simply hold on to it between rounds.

Claude Platform offers this as message threads, a beta feature of the Messages API. A message thread keeps the conversation on the server for a short time, so each later request carries only the new messages. No new endpoint is involved: the app still calls `POST /v1/messages`, adds one request field named `thread`, and receives the usual message in response. The first request includes:

```json
"thread": {"type": "create"}
```

Every request of the thread also needs the beta header `message-threads-2026-08-12`. Storage is short-lived and best-effort, so the simulator should keep its own transcript too.